**Causes of Zoom Meeting SDK Web error 3712**

Error 3712, SIGNATURE_INVALID, shows up as "Signature is invalid" when the Zoom Meeting SDK for Web cannot verify the signature an app sends. The Zoom plugin in Anthropic's knowledge-work-plugins repository names four common causes. The SDK Secret may not match the SDK Key. The signature may have been produced with the wrong algorithm, where HS256 is required. The server's clock may be skewed relative to Zoom's. Finally, the signature's `appKey` field may be missing or incorrect.